Some gaps in stock data can be worked around as long as they are disclosed. Dollar figures on a buy list need unit cost, so an item lacking it appears in units alone, with the reason given. Drafting a purchase order needs a vendor, so unassigned items go under "vendor unknown" and the owner is asked. Absent a pack size or minimum order quantity (MOQ), amounts round to whole units and the omission is noted, while a nameless item is shown by SKU and marked as unnamed. These fallbacks come from the inventory-planner skill in Anthropic's Small Business plugin, where unit price is optional but helps with overstock cash and margin context.